`BetaUserMessageParam` appears twice when C# code builds a turn by hand for the Claude API's beta tool runner in the C# SDK. The first instance carries the tool result, a `BetaToolResultBlockParam` created from `toolUseBlock.ID` and filled by `getWeatherTool.ExecuteAsync(toolUseBlock, default)`. The second carries the follow-up text. Both come after a `BetaAssistantMessageParam` that holds Claude's response blocks as serialized JSON, and all three go into one `runner.PushMessages(...)` call.

```csharp
runner.PushMessages(
    new BetaAssistantMessageParam
    {
        Content = new BetaMessageContentParam(
            JsonSerializer.SerializeToElement(
                message.Content.Select(block => block.Json).ToArray()
            )
        ),
    },
    new BetaUserMessageParam { Content = new List<BetaContentBlockParam> { toolResult } },
    new BetaUserMessageParam { Content = "Please be concise in your response." }
);
```